Granting Claude access to financial data held in PocketSmith, and withdrawing it later, both stay in the user's hands. On connecting, the user signs in with PocketSmith, and the access given can be revoked whenever the user chooses. OAuth is the authorization mechanism behind this sign-in, and it is how Claude connects through the PocketSmith Complete Access connector in the Claude marketplace.